**Q: Same unpinned, organization-owned plugin, content scanning enabled, yet new versions go live at different times. What decides it in Claude Enterprise?**

The origin of the version decides it:

- A version uploaded through the Plugins API is normally served at once.
- A version saved in claude.ai or stored by a Git synchronization might wait for its content scan, in which case it is stored and the served version stays as it was. If it does not wait, it is served at once.
- A version that a member or an administrator publishes into the plugin is served, and pinned, when the publish goes through.

Immediate serving carries a risk. A version served at once can leave members without the plugin during its scan, and after the scan if it fails.